A newly promoted engineering director is redrawing her team structure now that AI writes much of her group's code. She wants to hear how leaders at other companies are handling the same change, in their own words.

Office Hours with Boris Cherny covers this ground. In the series, Boris Cherny, Creator of Claude Code at Anthropic, talks with technical leaders to uncover what is changing for their teams. The topics run from how those teams build with Claude Code to organization design and the shifting workflows that come with it. The premise is that the best engineering teams are rethinking how they work with AI. One place for her to start is the Q&A with Spotify, published with a full transcript, in which Cherny talks with Chief Architect and VP of Engineering Niklas Gustavsson.